# The `Unknown command` message in Claude Code

Commands in Claude Code are names typed after a `/`, and the command menu lists the ones available in the current session. When you submit a name in an interactive terminal session and it matches nothing, Claude Code runs nothing and repeats the name back:

```text
Unknown command: /hepl. Did you mean /help?
```

The suggestion is the nearest command name or alias among those that the menu lists for this session. If no entry is close, the message stops after the name.

Three causes account for most cases. The first is a typing error, as with `/hepl`. The second is a real command whose requirement the session doesn't meet, such as platform, plan, or authentication method; `/web-setup`, `/schedule` and `/auto-mode-setup` can be missing for this reason. The third is a command supplied by a plugin or an MCP server that isn't installed or connected in the session. Organization policy can look different, because some commands that it disables reply with their own text, such as `Cloud sessions are disabled by your organization's policy`.

Recovery starts with the suggestion: run it if it's what you meant. Otherwise, type `/` and part of the name to see what the session offers. When a documented command comes back as unknown, its row in the commands reference names the requirement to check.

Typos were handled differently before v2.1.236. Pressing `Enter` while the menu showed a near match ran that match, so `/hepl` ran `/help` and this message didn't appear.